**Test plan for a Python `pause_turn` resume block (Claude API)**

The code under test continues turns that stopped with `pause_turn`, the stop reason given when server-side tools reach the API's iteration limit. It runs right after each request and before other `stop_reason` checks. Here `extra` holds the `container` argument once a response has supplied one.

```python
for _ in range(5):
    if response.stop_reason != "pause_turn":
        break
    messages.append({"role": "assistant", "content": response.content})
    if response.container:
        extra = {"container": response.container.id}
    response = client.messages.create(
        model="claude-opus-5-6", max_tokens=16000,
        messages=messages, tools=tools, **extra
    )
if response.stop_reason == "pause_turn":
    raise RuntimeError("giving up: turn still paused after 5 resumes")
```

Initialize `extra = {}` once, before the first request, replace `client` with a stub that returns scripted responses, and assert the following.

1. **No pause.** An `end_turn` response leaves the block at once, with no additional request.
2. **Endless pauses.** A stub that always pauses receives 5 resume requests, and the `RuntimeError` follows. Write the same test for a loop that handles `pause_turn` by appending and resending without this block, because it needs a cap too.
3. **Container carried forward.** Script a response with a code execution `container`, then a paused one without. The next request must still send the first ID. A resume that lacks it starts in a new container and loses the files written earlier.
4. **Skills variant.** For an agent that uses Skills, change the assignment so that requests send `container={"id": <id>, "skills": [...]}`, and assert that shape instead of the bare ID.